The `limit` parameter caps each response from the Activity Feed of Anthropic's Compliance API, with a default of 100 and a maximum of 5,000. Activities are ordered newest first, and activity ID breaks ties between entries that share a `created_at` value. Because `limit` is a ceiling, a page may contain fewer activities while `has_more` remains `true`. Paging ends only once `has_more` is `false`.